Keeping current operations running typically costs 2-4% of revenue in capital spending, which is maintenance CapEx; spending required for expansion is growth CapEx. A rise in accounts receivable plus inventory, less accounts payable, uses cash, and that balance is net working capital (NWC), modeled either in days (DSO, DIO, DPO) or as a percentage of revenue. Both sets of assumptions belong to the unlevered free cash flow step of the DCF process in `valuation-methodologies.md`, from the initiating-coverage skill in Anthropic's financial-services repository.